Platform availability for Claude Opus 4.5 covers six services:

- Claude API
- Amazon Bedrock (bedrock-runtime)
- Claude Models on Google Cloud (Google managed)
- Claude Models on Google Cloud (Anthropic managed)
- Microsoft Foundry
- Claude Platform on AWS

Google Cloud appears twice because the Google managed and Anthropic managed offerings count as separate platforms. The model's status is Deprecated: it still functions but is no longer recommended, and Claude Opus 5.6 is its recommended replacement.